The web search tool on the Anthropic API attaches citations to its results: according to Anthropic's May 7, 2025 announcement, every web-sourced response includes citations to source materials. The citations let users verify the information directly. Anthropic called this "particularly valuable for sensitive use cases that require accuracy and accountability."